Separate accounts are a prerequisite in Anthropic's Verification Portal for any company that has both internal use and customer use. Internal use means assistants, coding help, or data analysis for you or your team. Customer use means a product or service that people outside your business use. When linking cloud accounts, a company with both keeps each use in its own cloud account.